A museum's digital coordinator plans an exhibit browser that will show up inside Claude's chat. He intends to reuse the museum website's approach, pulling scripts, stylesheets and pictures from various servers, and asks whether that carries over.

Mostly it does not. An MCP app widget, the HTML interface that an MCP tool can render in chat, runs in an iframe under two layers of restriction at once: an HTML `sandbox` attribute and a restrictive Content-Security-Policy (CSP). The `build-mcp-app` skill of the mcp-server-dev plugin in anthropics/claude-plugins-official states the practical effect: almost nothing external is allowed, so widgets should be self-contained. For his browser, that means inlining the `ext-apps/app-with-deps` bundle, putting styles in a `<style>` tag, using system fonts, sending images as `data:` URLs in the tool result, fetching data through `app.callServerTool()` and opening links through `app.openLink({url})`.